A consolidation accountant whose employer holds bank balances in several currencies has three cash subtotals and needs to connect them to the opening and closing balances. The indirect-method cash flow reference format in the financial-statements skill, part of Anthropic's knowledge-work-plugins finance plugin, shows what follows operating, investing and financing activities:

```
Effect of exchange rate changes on cash

Net Increase (Decrease) in Cash and Cash Equivalents
Cash and cash equivalents, beginning of period
Cash and cash equivalents, end of period
```

Currency movement gets its own line, placed after the financing subtotal and outside all three activity groups. The net increase or decrease appears next, and the statement finishes with the beginning balance and then the ending balance. She follows that order and sends the draft to a qualified financial professional, since the skill does not provide financial advice.